When a prompt cache warm-up on the Claude API is built by cloning a real request and setting `max_tokens: 0`, some fields may need removal, or the call returns an `invalid_request_error`. If the real request specifies an output format or one of two tool-choice types, those settings cannot come along. The exact offenders are `output_config.format`, `tool_choice` of `{"type":"any"}`, and `tool_choice` of `{"type":"tool"}`, and each triggers the error by itself.